A product manager wants a Notion page with pros on the left and cons on the right. She plans to create the empty side-by-side layout through the API first and fill it in later.

That plan breaks a creation rule recorded in the notion-api skill of Anthropic's claude-tag-plugins repository. A side-by-side layout is a `column_list` block whose children are `column` blocks, and the columns hold the content blocks. It must be created with at least 2 columns, each with at least 1 child, so both sides need content from the start. Both block types use the payload `{children?}`.

```json
{"type": "column_list", "column_list": {"children": [
  {"type": "column", "column": {"children": [
    {"type": "paragraph", "paragraph": {"rich_text": [{"text": {"content": "Pros"}}]}}]}},
  {"type": "column", "column": {"children": [
    {"type": "paragraph", "paragraph": {"rich_text": [{"text": {"content": "Cons"}}]}}]}}
]}}
```